`curl --noproxy '*' --connect-timeout 5` tests whether a blocked host is really blocked from the container of Claude Code's self-hosted Agent Proxy in Kubernetes. Aim it at an open HTTPS port, such as `10250` on the node. A certificate error is a failed check, because it shows that the connection got through the NetworkPolicy. Some network plugins still allow a pod to reach its own node, so look at the plugin's settings if the node's address answers.

```bash
curl --noproxy '*' --connect-timeout 5 https://<node-address>:10250
```